After rewriting the instructions for a garden-design agent, a developer wants to compare today's behavior with a run from last spring and assumes the old conversation has long since expired. Unless someone deleted it, it is still there. Sessions in Claude Managed Agents (beta on the Claude API and Claude Platform on AWS) are stateful resources, and their transcripts persist until you delete them. A Developer or Admin can find the spring session on the Claude Console Sessions page at `platform.claude.com/sessions` and open it in the session viewer.

Persistence also means that removing a transcript takes a deliberate deletion. As for retention terms, Claude Managed Agents is not eligible for ZDR (zero data retention). The single exception is self-hosted Managed Agents under Legacy ZDR.